Someone rewrote the packing checklist on an event planner's Confluence page, and she wants the text as it stood before the latest edits.

The endpoint reference in the confluence-api skill of Anthropic's claude-tag-plugins repository points to the page's version history. She first lists the versions, sorting by `-modified-date` so the newest come first:

```
GET /api/v2/pages/{id}/versions?sort=-modified-date
```

That listing also takes `body-format`, `cursor` and `limit`. Once she has picked the earlier version's number, a second call returns that one historical version, including its body:

```
GET /api/v2/pages/{id}/versions/{versionNumber}
```

Pages are not the only content with history. Blog posts, footer comments (the thread at the bottom of a page) and attachments have their own endpoints: `/api/v2/blogposts/{id}/versions`, `/api/v2/footer-comments/{id}/versions` and `/api/v2/attachments/{id}/versions`.